`"drop_block"`, a value of the Claude API's `prefix_mismatch_behavior` field for preserved thinking, needs `adaptive` thinking. This matters for a conversation in which each model has its own `system` or `tools`, since `"drop_block"` is the usual answer where one model runs the prefix check (the test for unchanged history) on another model's thinking blocks. Without adaptive thinking, move the conversation to one shared `system` and `tools`, and delete all earlier thinking once.